**Which arrives first, the answer or the reasoning?**

*I'm laying out a two-pane view for streamed Claude Messages API replies, with reasoning on the left and the answer on the right. What order do they come in, and how do I know when one ends?*

Reasoning precedes the answer whenever Claude thinks. They are separate content blocks, each numbered by `index` and each opened by `content_block_start` and closed by `content_block_stop`. An example `claude-opus-5-6` stream with adaptive thinking runs like this:

1. `content_block_start` at index 0, type `thinking`
2. `thinking_delta`, then `signature_delta`
3. `content_block_stop` at index 0
4. `content_block_start` at index 1, type `text`
5. `text_delta`
6. `content_block_stop` at index 1

The left pane may stay unused, since under adaptive thinking Claude decides whether to think.